**Giving an Agent SDK session a new capability with a file on disk**

To teach Claude a task such as a security scan in a Claude Agent SDK session, write the instructions in Markdown and put YAML frontmatter above them. Claude decides when to use them from the `description` field. The result is a skill, stored in its own directory as `SKILL.md`, for example `.claude/skills/security-check/SKILL.md`:

```markdown
---
name: security-check
description: Run a security vulnerability scan
---

Analyze the codebase for security vulnerabilities including:
- SQL injection risks
- XSS vulnerabilities
```